An application can send too much traffic to the Claude API in three ways: too many requests in a minute, too many input tokens in a minute, or too many output tokens in a minute. These limits are abbreviated RPM, ITPM and OTPM. A caller that stays under its request count can therefore still be limited on tokens. Whichever limit is crossed, the HTTP status is 429 and the error type is `rate_limit_error`.